Among the tools listed for auxi, a Claude marketplace plugin for PowerPoint, ten carry the `darwin_` prefix, matching Darwin, which the plugin uses to draft new slides. They are:

```
darwin_add_slides
darwin_fill_slides
darwin_generate_slides
darwin_image_to_slide
darwin_pdf_to_powerpoint
darwin_rebrand
darwin_resize
darwin_sanitise
darwin_summarise
darwin_translate
```

Note the British spellings in `darwin_sanitise` and `darwin_summarise`.